**Terminal and Online Paths in the SumUp Plugin Compared**

The SumUp plugin for Claude documents two families of SumUp checkout integration, terminal and online, and its decision framework helps a developer choose a path. The framework addresses in-person point-of-sale (POS) apps with card readers, embedded online checkout widgets, and server-side payment orchestration via API.

| | Terminal solutions | Online options |
|---|---|---|
| Documented entries | Android Reader SDK, iOS Terminal SDK, Tap to Pay, Cloud API, Payment Switch | Checkout Widget, Checkouts API, React Native SDK, Swift Checkout SDK, webhooks, alternative payment methods |
| Number of entries named | Five | Six |

Both columns contain software development kits (SDKs) as well as an API. The Android Reader SDK and iOS Terminal SDK fall under terminal solutions, while the React Native SDK and Swift Checkout SDK fall under online options. The Cloud API is grouped with the terminal solutions, and the Checkouts API is grouped with the online ones. Tap to Pay and Payment Switch complete the terminal list. The Checkout Widget, webhooks and alternative payment methods complete the online list.

The security practices are stated for the plugin as a whole. According to its marketplace listing, the plugin enforces SumUp's security best practices throughout development. API keys are kept server-side, and handling of raw card data is prevented. Checkouts are created server-to-server, and each transaction needs a unique reference so that duplicates are prevented.